An escape-room company has a hint generator and a marketing site in the same Azure Kubernetes Service (AKS) cluster, each with its own managed identity. The developer's first idea was to filter callers in application code so that only the hint generator could use the Claude API.

An Anthropic federation rule expresses this in its `match` block, which lists what a Microsoft Entra token must carry to be exchanged. For an Entra Workload Identity pod it holds `audience` and a `claims` object:

```json
"match": {
  "audience": "<APP_ID>",
  "claims": {
    "oid": "9f8e7d6c-1a2b-3c4d-5e6f-...",
    "tid": "<TENANT_ID>"
  }
}
```

`oid` takes the object (principal) ID of the hint generator's managed identity, which differs from its client ID. `tid` takes the Entra tenant ID. For v2.0 tokens, `audience` is the client ID of the app registration representing the Claude API, copied from a decoded token's `aud`.